Whole-response parsing is the reason Anthropic's ticket classification example for the Claude API doesn't stream. Its Python code runs regular expressions over Claude's complete reply in one go to find the summary and the intent. The two versions of the classifier write the request slightly differently. The evaluation call below, with `DEFAULT_MODEL` holding the Claude Haiku 5.5 ID `"claude-haiku-5-5"`, says nothing about streaming:

```python
message = client.messages.create(
    model=DEFAULT_MODEL,
    max_tokens=2048,
    output_config={"effort": "low"},
    messages=[{"role": "user", "content": classification_prompt}],
)
```

The deployed call adds one more argument to this list and states the choice explicitly as `stream=False`.